**Recipe: build a link list from Claude's streamed search results**

Goal: show readers which pages a Messages API web search returned. The request below streams the answer text with the Python SDK:

```python
import anthropic

client = anthropic.Anthropic()

with client.messages.stream(
    model="claude-opus-5-6",
    max_tokens=1024,
    tools=[{"type": "web_search_20250305", "name": "web_search", "max_uses": 5}],
    messages=[{"role": "user", "content": "What is the weather like in New York City today?"}],
) as stream:
    for text in stream.text_stream:
        print(text, end="", flush=True)
```

Links are found in the underlying server-sent events. In Anthropic's sample response to this request, they sit in a block of type `web_search_tool_result`, and its `content_block_start` event carries the full `content` array. The block then stops without sending a single delta, so the start event is the one to inspect.

Each array entry of type `web_search_result` has four data fields: `title`, `url`, `encrypted_content` (a string) and `page_age`. The sample's `page_age` is `null`, so allow for that value.

This helper takes the `data` payloads of a raw stream, already parsed into dictionaries:

```python
def collect_links(events):
    links = {}
    for e in events:
        if e["type"] != "content_block_start":
            continue
        block = e["content_block"]
        if block["type"] == "web_search_tool_result":
            links[block["tool_use_id"]] = [
                (r["title"], r["url"])
                for r in block["content"]
                if r["type"] == "web_search_result"
            ]
    return links
```

The dictionary key ties each list to its search. A `tool_use_id` such as `srvtoolu_014hJH82Qum7Td6UV8gDXThB` equals the `id` of the preceding call block, whose type is `server_tool_use` rather than `tool_use` and whose name is `web_search`. Note that Amazon Bedrock's `bedrock-runtime` endpoint does not stream plain server-sent events.